**What command-development says an agent-launching command should document**

The command-development skill in the plugin-dev plugin advises that a Claude Code slash command which launches a plugin agent should document the agent's capabilities and reference the plugin resources the agent uses. Its code-reviewer example does both:

```markdown
The agent will analyze:

- Code structure
- Security issues
- Performance
- Best practices

Agent uses plugin resources:

- ${CLAUDE_PLUGIN_ROOT}/config/rules.json
- ${CLAUDE_PLUGIN_ROOT}/checklists/review.md
```

`${CLAUDE_PLUGIN_ROOT}` is an environment variable that resolves to the plugin's absolute path.